**My event stream closed right after `session.deleted`. Is that a bug? And where do real errors show up?**

That closure is expected. In Claude Managed Agents (beta), `session.deleted` reports that the session was deleted, and it ends any event stream that is active. Nothing more will be emitted by that session, so your client can stop waiting for events from it.

Errors during processing have their own event, `session.error`. It includes a typed `error` object, and that object has a `retry_status`. SDK spellings vary: C# and Go use `Error` and `RetryStatus`, while Java and PHP write the status field as `retryStatus`.